**Q: I'm new to connecting things to Claude. How does Pine Labs Payments Assistant get into my merchant account, and how much will Claude be able to see?**

Access uses OAuth, a sign-in and authorisation method. In practice, you sign in with your Pine Labs credentials and authorise the accounts you want connected. Claude can only see data for accounts that you authorise, so an account you have not authorised stays out of its view. Once that step is done, Pine Labs Payments Assistant, which is listed as a plugin in the Claude marketplace, lets you ask about orders, transactions, settlements, subscriptions and success rates for those accounts in plain language.